Someone new to the Claude API needs to know how to get an API key and make a first request before anything else. Claude Academy teaches these steps together with multi-turn conversations, system prompts, temperature, streaming of responses and structured data. All of these topics sit in the first module of the course "Building with the Claude API", which is named "Accessing Claude with the API".